**Q: Added a vendor's org ID as trusted ten minutes ago, yet their key still fails in my running session. Are we waiting on the vendor to approve something?**

No approval is pending, because the other organization has nothing to do. In Claude Managed Agents (beta), sandboxes that are already running don't pick up the change, so start a new session.

To recap the setup: someone with the admin role in the session's organization (the one that runs the session) opens the Security page in the Claude Console and enters the credential owner's organization ID under **Trusted organizations for sandboxes**, which holds up to 20. Trust won't help calls that fail with a key from any organization or that trigger another organization's Claude Code routine. Malicious sandbox code can also send your data to any organization you add.